The computer use tool (`computer_toolset_20260801`) has one notable gap in availability: it isn't currently offered in Claude Managed Agents. It is listed as stable on the Claude API, Claude Platform on AWS, Amazon Bedrock, Amazon Bedrock (bedrock-runtime) and Microsoft Foundry. Claude Models on Google Cloud carries the same stable status in both its Anthropic managed and Google managed versions. The tool gives Claude screenshot, mouse and keyboard control of a desktop.